Claude Managed Agents lets a session's first request read the agent's shared system prompt and tools from the prompt cache when another session of the same agent ran in the previous 5 minutes. Anthropic priced its runs of Chartography, a chart-reading benchmark, on that basis. A chart run on its own costs about $0.03 USD more with Claude Opus 5 or Claude Opus 5.5, and about $0.12 USD more with Claude Fable 5.1.